The owner of a mid-sized design agency worries that her rivals can buy the same AI tools she can. If everyone gets smarter software at lower prices, she asks, what will set her firm apart?

Sherif Mansour, Head of AI at Atlassian, raised the same question in Anthropic's case study on his company. His argument begins with an assumption: "If you assume that every customer, including ourselves, has access to more and more intelligence every year, and the cost also drops at the same time, then what is the most sustainable differentiation any company can have?" His answer was, "It's just the context." He acknowledged that the term sounds abstract and explained that "the context is really just the knowledge they have everywhere." On Mansour's reasoning, and under his assumption, the agency's most sustainable advantage would be its own knowledge.